Six hundred supplier invoices must be matched against purchase orders at a furniture manufacturer, and one agent working through the pile takes too long. The developer wants speed but fears an open-ended bill.

Dynamic workflows in Claude Managed Agents (beta, header `managed-agents-2026-04-01`) suit most work that needs more than one agent: jobs with many pieces, parallel jobs, and long tasks that should complete sooner. Audits, migrations, deep research and cross-checking are typical, and invoice matching is cross-checking. The agent writes a program that runs many agents in the background and combines their results.

Each agent in the run consumes tokens, so the developer should set a session budget, which caps the session's spend with workflow runs included. The amount is in cents: "500" means $5. Workflows are enabled under the `multiagent_20261001` type, which Amazon Bedrock doesn't offer.